`MFG_MARGIN_RULES` is the environment variable for margin rules in the Claude for Manufacturing plugin, and it holds JSON because margin is rarely one number. The object has a `default` margin plus `by_customer` and `by_job_type` objects for the margins that differ. The plant profile uses the identical shape when the rules are stored there instead.

```
MFG_MARGIN_RULES='{"default":0.32,"by_customer":{"EXAMPLE-AEROSPACE":0.28},"by_job_type":{"prototype":0.45}}'
```